**To wipe media out of a KMS-encrypted bucket, Anthropic's erasure role must be able to decrypt it too, right? This is for Enterprise Frontier Safeguards on S3.**

No. In the Amazon S3 Terraform setup file for a customer-held bucket with Enterprise Frontier Safeguards (EFS) on Claude Platform, the `anthropic-media-erasure` policy contains no KMS permissions at all. It holds exactly two statements:

- `ListMediaVersions` allows `s3:ListBucketVersions`, limited to the prefixes `media/*` and `safeguards-data/media/*`.
- `HardDeleteMediaVersions` allows `s3:DeleteObjectVersion`, a hard delete, on objects under those same two prefixes.

The media-erasure role can therefore find media versions and permanently remove them, and nothing else. The published Terraform copy is for review only. Your customer runs only the file from the **Connect storage** dialog box.